The `/ip-legal:portfolio` skill, from the ip-legal plugin in Anthropic's claude-for-legal repository, does not verify deadlines against the USPTO TSDR, WIPO or any other registry, and it does not read office records. It computes deadlines from the dates it is given, so its register is a working copy and the registry is the source of truth. A §8 trademark declaration shown as "filed" means that someone told the skill so, not that the USPTO accepted it. Acceptance must be confirmed through TSDR or the IP management system.